Adding a credential to a vault on Claude Models on Google Cloud (Anthropic managed) with `POST /v1/vaults/{vault_id}/credentials` is not authorized by `vaults.create`. Likewise, `DELETE /v1/vaults/{vault_id}/credentials/{credential_id}` is not authorized by `vaults.delete`. Both requests, and any change to an existing credential, need the Google Cloud IAM permission `vaults.update`. To read a credential the caller needs `vaults.get`, and to archive it the caller needs `vaults.archive`.